**Q: One coding agent, three backends: Claude Opus 4.7, Claude Sonnet 5.5 and Claude Sonnet 4.6. Can a single effort constant cover them all?**

A shared constant would miss the recommended starting point on at least one model. Effort (`output_config.effort` in the Messages API) trades tokens for thoroughness, and the suggested level for agentic coding depends on the model.

Claude Opus 4.7 should begin at `xhigh`. Claude Sonnet 5.5 should begin at `medium` when the task is well specified, then go to `high` for harder or longer jobs. Claude Sonnet 4.6 is recommended at `medium`. All three default to `high` on the Claude API, so each of these starting values has to be sent explicitly. A lookup in Python handles it:

```python
STARTING_EFFORT = {
    "claude-opus-4-7": "xhigh",
    "claude-sonnet-5-5": "medium",  # "high" for harder or longer tasks
    "claude-sonnet-4-6": "medium",
}
```